**I have full AWS admin rights. Is that enough to set up Claude federation?**

*I run our AWS account and was asked to connect an ECS task to the Claude API with Workload Identity Federation. Can I finish it alone?*

AWS access covers only part of the job. You also need permission in the Claude Console, for your Anthropic organization, to create three kinds of resources: service accounts, federation issuers, and federation rules. If you lack that, get it granted or work with someone who has it.

On the AWS side, two things must be in place. The workload (an EKS pod, ECS task, Lambda function, or EC2 instance) needs an attached IAM role, and either the `aws` CLI or an AWS SDK must be available inside it.